Spans exported to an Anthropic telemetry destination come in one of two modes, "metadata_only" or "content". A Terraform configuration that needs to know which mode an OpenTelemetry destination uses can read it through the Anthropic Terraform provider. The `anthropic_telemetry_destination` data source reports the mode as a String that describes what the exported spans contain, under the name `traces.content_mode`.